**Q: Part of our stack still calls a Claude model from before the 4.6 generation. Our org had the old US-only opt-out, which has since been migrated. Are those calls now 10% more expensive?**

No. The pricing of legacy models is unaffected by the migration from the global routing opt-out. Claude models earlier than Claude 4.6 are billed at standard pricing, while the 1.1x multiplier for `inference_geo: "us"` belongs to Claude 4.6 and later models.

Be careful not to add the parameter to those older calls. Pre-4.6 models don't support `inference_geo`, the Claude API setting that controls where inference runs, and any request to them that includes it returns a 400 error.